Server-side compaction summarizes Claude API conversation history, and context editing clears older content on the server. Either one restarts the prompt cache only at the moments when it actually summarizes or clears something. Client-side trimming, where application code removes history on every turn, restarts the cache on every turn. With context editing, each clear restarts the cache at that point, so it should remove enough at once to be worth the restart, and recall should be checked on an eval.